Seventy-four thousand lines of JSON logs in `app.log` are searched with grep by agents inside their cloud sandbox. The rest of the evidence arrives differently: custom tool handlers on the user's own computer, outside the cloud, return the contents of `metrics.json`, `deploys.json` and `diffs/`. Together these files point to two root causes behind three pages, with some self-healing errors planted as a decoy. This invented e-commerce incident is the scenario for the "Ship Your First Managed Agent" workshop in Anthropic's cwc-workshops repository.